Multiple tool calls are a normal part of tool use in the Claude API: a single response can request several tools, each through a `tool_use` block. Your code should handle every one of those calls before continuing the conversation. The results then travel back together in a single `user` message, not spread over one message per tool.